**Q: I'm fairly new to Terraform and was poking around the Anthropic provider's list of agents. Under the web fetch settings there's something called `only` with a list of tools inside. What does that list mean, and how long can it be?**

That list names the tools whose results contribute URLs that the agent's `web_fetch` tool may fetch. In the Anthropic Terraform provider's `anthropic_beta_agents` data source, the read-only attribute is found here:

```
items.tools.agent_toolset_20260401.configs.web_fetch.url_sources.server_tool_results.only.tools
```

The enclosing `server_tool_results` block concerns results from the `web_search` and `web_fetch` tools. The list has at least 1 entry and at most 128, and no two entries share a name. An empty `only` list is rejected. To allow no tool's results, the configuration uses the "none" variant instead.